Near the end of onboarding, a newly hired IP specialist asks the assistant what else it can take off his desk. He has been let down before by tools that suggested features they did not have.

The ip-legal plugin in Anthropic's claude-for-legal repository covers this in its cold-start-interview skill, the setup interview that writes a profile of the user's practice. A skill here is a task the plugin runs, such as `/ip-legal:clearance` for a proposed trademark or `/ip-legal:portfolio` for renewal status. Among the failure modes to avoid, the interview lists: "Don't promise things the other skills can't deliver. Check what skills exist in this plugin before offering them."

So before proposing a next step to the specialist, Claude is instructed to confirm that the ip-legal plugin contains a skill for it. The check matters at this stage because the interview closes by proposing starter skills and offering a test run.